**The product-legal setup interview, in order**

This sequence follows the early part of the cold-start-interview skill, which sets up the product-legal plugin in Anthropic's GitHub repository anthropics/claude-for-legal.

**First, the opening.** Claude tells the user that product counsel sits closest to the company of any legal practice and varies most between places, so it must learn the local meaning of "risky" before judging anything risky.

**Next, the plan.** Claude previews questions about the company, the review process and earlier blocks, then says it wants ten past launch reviews: "Not the PRDs — *your* reviews. That's where your calibration lives." PRDs are product requirements documents.

**Then, the role question.** The user's role feeds the work-product header and output framing of every skill in the plugin. Lawyers get "ATTORNEY WORK PRODUCT"; non-lawyers get research framing plus attorney-review checkpoints before a launch clears.

**After that, the connector check.** For anything not connected, Claude explains how to connect it. The skill's example is Jira: in Claude Cowork, Settings → Connectors → Add → Jira → sign in; in Claude Code, add the Jira MCP to the config or use `/mcp`. The plugin works without Jira, with the user pasting PRDs and review docs, but connecting it lets the launch-watcher agent pull tickets automatically.

**Recording.** The answers go into the plugin config as `## Who's using this` and `## Available integrations`, placed immediately after `## Who we are`. `## Outputs` is updated so the header is conditional on role.

**Later.** A user who adds a connector afterward runs `/product-legal:cold-start-interview --check-integrations`.